**Q: Is the IronFlock connector for Claude only aimed at software developers? I manage a production line and I don't write code.**

No, developers are only one of four audiences. The IronFlock listing in the Claude marketplace names engineers, production teams, system integrators and developers as the people it serves, so a production manager falls within the intended group. All four are described as using the connector for the same purpose: interacting with their connected infrastructure through Claude. IronFlock presents itself as a bridge between AI and industrial operations, and one of its listed capabilities is analyzing machine telemetry, production data and operational KPIs in natural language.